AUTHORITATIVE sources, meaning official and approved brand documentation, are exempt from any hard recency cutoff in the discover-brand skill of Tribe AI's Brand Voice plugin. Its source ranking states that official brand guides remain valid regardless of age unless a newer version explicitly supersedes them. This differs from the OPERATIONAL, CONVERSATIONAL and CONTEXTUAL categories, which face a 12-month cutoff at the deep-fetch stage.